**`resumption_token_unusable` (HTTP 400)**

`resumption_token_unusable` is an error code of the beta Claude Messages API with HTTP status 400. It says that the request could not continue from `resumption.token`, the token taken from a paused response. To start a new turn, remove the token along with the blocks that were appended. On a Thread, create a new Thread instead.